**`workspace:developer` scope for the ZDR eligibility check**

`workspace:developer` is the scope that a Workload Identity Federation token must carry when a workload runs Claude Platform's check of which customers ("end customers") are eligible for zero data retention (ZDR) on certain models. A person working on their own machine doesn't use that token and relies on CLI sign-in. Whichever credential is used, it needs the developer role or a higher one.